**One cluster still serves the old MCP tunnel certificate: test or revoke yet?**

Neither. Take a Claude Enterprise MCP tunnel in two clusters, with a server certificate that you supplied, where only one cluster has switched to a certificate from the new certificate authority (CA). Testing waits until both serve the new certificate, and revocation waits until a tool call through the tunnel succeeds, since revoking cuts off installs on the old CA at once. After the pass, an Owner finds the CA by its old fingerprint and revokes it under **Certificates** on the tunnel's page.